Why might Claude Sonnet 4.6 be unaware of something that happened in October 2025? Its training data runs only up until August 2025. Every Claude model has an end date of this kind, and events or information that came later may be unknown to it. Anthropic's constant updating of Claude's data does not remove the limit for a given model. The name for that end date is the knowledge cutoff.